Capacity per server on self-hosted Claude Managed Agents with `store.backend: postgres` follows from one number. At `64`, a server runs 64 turns, keeps 16 extra slots for subagent turns alone, and gives workflow agents a separate limit of 64. At `8`, a quarter would be 2, so the floor of `4` subagent slots applies. At the default of `128`, the result is 128 turns plus 32 subagent turns. That number is `scheduler.max_concurrent_turns` (`CMA_SCHEDULER__MAX_CONCURRENT_TURNS`), and its minimum is `1`.